**How corroboration affects a brand element's rank**

When independent brand materials agree on an element, that element ranks higher, and when one of them contradicts it, it ranks lowest. Contradiction by another source brings a score of 0.1, lower than the 0.4 given to an element that shows up in only 1 source. Two independent sources raise the score to 0.7, and 3 or more raise it to 1.0. Tribe AI's Brand Voice plugin for Claude Cowork applies this scale in its discover-brand skill as Cross-Source Consistency, the last of five ranking factors, which counts for 10%.